**Nothing was deployed, yet every chat fails**

A catering company's quote assistant worked on Monday. On Tuesday each request returns a 400 error, and the repository shows no new commits. An administrator had changed a setting for the whole organization.

The assistant relies on message threads in the Claude API (beta, header `message-threads-2026-08-12`) to send only new messages, and some organization settings rule threads out. In a `thread_unsupported_request` error, `error.details.unsupported` names the cause when that field is present:

| Value | Cause |
| --- | --- |
| `inference_hooks` | The organization has Inference hooks turned on. |
| `hipaa` | The organization has HIPAA readiness enabled. |
| `fallbacks` | The request sets `fallbacks`, and the organization can't use `fallbacks` with threads. |

Here the value is `inference_hooks`. While either of the first two settings is on, send the full conversation without `thread`. For the third, removing `fallbacks` from the request is also an option.